**`inferenceCredentialKind: "interactive"` and gateway single sign-on**

`inferenceCredentialKind` set to `interactive` is one half of turning on single sign-on to an LLM gateway in Claude Desktop managed configuration. The other half is `inferenceGatewayOidc`, which describes the identity provider, for example its issuer and client ID. Supply both keys. If you set `interactive` and omit `inferenceGatewayOidc`, Claude Desktop selects a different mode, in which the gateway itself acts as the authorization server.